Rafael, a freelance full-stack developer, has his environment ID and key ready and wants to get the claude-quickstarts Vercel self-hosted sandbox demo online. One detail puzzles him: the deploy asks for a webhook secret he doesn't have yet.

Any placeholder works for now. The real secret is issued only when the webhook URL is registered in the Console, and that URL is printed by the first deploy. The commands are:

```sh
cd vercel
npm install
vercel link
vercel env add ANTHROPIC_ENVIRONMENT_ID     # the env_... ID from the setup step
vercel env add ANTHROPIC_ENVIRONMENT_KEY
vercel env add ANTHROPIC_WEBHOOK_SECRET     # any placeholder for now
vercel deploy --prod                        # prints https://<project>.vercel.app
```

The ID identifies the self-hosted environment created by `ant apply .`, and the key is the one minted for it in the Console. Once the URL appears, Rafael registers the webhook and swaps in the real secret.